Lowest-scoring baseline cases are the sample used to inspect grading before round 1 of `/claude-api hillclimb`, the workflow for improving a Claude-powered app against a fixed eval. A handful is enough. For each one, read three things: the model's actual output, the reasoning of the judge that graded it, and the expected value (the ground truth). Then ask whether the judge was fair and whether the ground truth is correct. If the rubric or expected value is wrong, every round will chase a fix for what is really a measurement error.